One request can carry two different prompt sizes for pricing purposes: the long conversation that a summary is written from, and the prompt that the following reply uses. The Messages API prices each by its own size when compaction at a token threshold fires. Anthropic's 45-request sessions on Claude Haiku 5.5, measured October 21, 2026, showed where those prompts landed under the default trigger of 150,000 tokens. Every session had 3 summaries and 15 replies whose prompts exceeded 100,000 tokens, the size above which that model's long context prices apply.